Food-truck owners pay a small agency for menu copy, and the agency's developer wants to know how many tokens each client consumed in a test of `claude-opus-5-6`. Her OpenAI Python SDK script also tries to print a finer breakdown, which never shows anything.

With OpenAI SDK compatibility, Anthropic's evaluation-oriented layer for calling the Claude API from an OpenAI SDK, `usage` holds three fully supported counts: `prompt_tokens`, `completion_tokens` and `total_tokens`. Its `prompt_tokens_details` and `completion_tokens_details` breakdowns are always empty, so the report should rest on the three counts.

```python
import os
from openai import OpenAI

client = OpenAI(
    api_key=os.environ.get("ANTHROPIC_API_KEY"),
    base_url="https://api.anthropic.com/v1/",
)
response = client.chat.completions.create(
    model="claude-opus-5-6",
    messages=[{"role": "user", "content": "Describe a brisket taco in one line."}],
)
usage = response.usage
print(usage.prompt_tokens, usage.completion_tokens, usage.total_tokens)
```